**How generative AI is trained, and what follows from it**

Generative AI, the kind of AI that creates new content, is trained on massive amounts of text and then refined to follow instructions. Claude Academy's AI Fluency for K-12 Educators course draws two consequences from this. The first is breadth: the AI can discuss almost any topic. The second is a risk: the AI can sound confident even when its answer is wrong.